**The "find issues until the list stops growing" workflow pattern**

"Find issues until the list stops growing" names a round-based search pattern for dynamic workflows in Claude Code. A dynamic workflow is a script, written by Claude, that orchestrates many subagents. In this pattern the workflow keeps searching round after round and stops when new rounds turn up nothing new. Hunting for flaky tests is one example:

```text
use a workflow to find flaky tests in this repo: run the suite repeatedly, record which tests fail intermittently, and stop once two rounds in a row find nothing new
```